To find out which classic Zoom OAuth scope goes with a given Zoom Events API, whether for exhibitors, file uploads, hubs, registrants, reports, sessions, speakers or ticket types, a developer can consult a scope-by-scope listing drawn from Zoom's page at developers.zoom.us/docs/integrations/oauth-scopes/. Those areas are only part of its Zoom Events group. The listing ships with the Zoom plugin for Claude in the anthropics/knowledge-work-plugins repository, under the path `partner-built/zoom-plugin/skills/oauth/references/classic-scopes.md`.